**Capping thread count for an async Java client without stalling it**

To limit resource use, it is tempting to create one fixed-size pool and let all of a client's async work run on it. In the Anthropic Java SDK this can backfire. An open async stream occupies a thread for its whole duration, so four streams on a four-thread pool leave nothing to start other Claude API requests or process their responses, and those calls are delayed. Avoid it by never giving one bounded executor to both `streamHandlerExecutor` (stream handlers) and `completionExecutor` (other async work, settable in the latest SDK version).